**Q: I bumped `max_tokens` to 32000 in my Node script and now nothing goes out over the network at all. What's blocking it?**

The Anthropic TypeScript SDK is. For a non-streaming Messages request it estimates the possible duration from `max_tokens`. Above 21,333 the estimate exceeds 10 minutes, so, when no `timeout` is set, it throws an `AnthropicError` without sending anything. `AnthropicError` is the parent class of `APIError`, so a check for `APIError` won't match it.

You have three ways out:

1. Stream the response, which is the recommended fix.
2. Reduce `max_tokens` to 21,333 or less.
3. Set any `timeout` on the client or request, which turns the check off. Pick this only when the first two aren't possible.

```typescript
const stream = client.messages.stream({
  max_tokens: 32000,
  messages: [{ role: "user", content: "Hello, Claude" }],
  model: "claude-opus-5-6"
});
const message = await stream.finalMessage();
```